**I'm writing error handling for Claude Managed Agents. Which operations can fail because the agent's geography setting isn't permitted?**

Three of them. The `inference_geo` pin in an agent's `model` object selects the geography that serves its model requests, and the platform compares it with the workspace's `allowed_inference_geos` list at each of these points:

1. When the agent is saved.
2. When a session is created from the agent.
3. On every turn the session serves.

The third check is the one your code can't clear up front. A session that started without trouble depends on the allowlist for as long as it runs. If the list is later narrowed and no longer includes the pinned value, that running session refuses further turns, so handle failures at turn time as well as at creation.